**Worked Example: What Attention's Platform Does With One Sales Call**

This example follows a hypothetical call through Attention's AI sales platform, using the behavior described in Anthropic's case study. Attention integrated Claude Haiku, Sonnet and Opus; the case study does not state their versions.

Suppose a customer describes a pain point, mentions a feature gap and says, "we're evaluating options."

1. **Reading intent.** That phrase means something different from "we're not in a position to move forward this quarter." According to the case study, Claude consistently outperformed alternatives at understanding this kind of intent and subtext.
2. **Updating records.** Claude analyzes the transcript and fills CRM (customer relationship management) fields in Salesforce or HubSpot.
3. **Drafting the email.** The follow-up that Claude writes refers to the specific pain point from the conversation.
4. **Routing to other teams.** The system extracts the snippet about the feature gap and sends it to the product team's tracking system. Had Claude detected a sentiment or keyword signaling churn risk, the risk of losing the customer, an alert would have gone to the Customer Success team. This routing does not rely on fixed keyword rules: Claude interprets the conversation, and Attention's platform routes the result.
5. **Asking across many calls.** A sales leader can later make a request such as "Generate a report on why we lost deals to Competitor X last quarter," or configure automated triggers that surface churn risk.

Because Claude followed complex system prompts precisely, Attention's engineers could support a wide variety of sales tasks without a separate pipeline for each. The case study reported that 90% of post-call administrative work was automated, with accuracy that customers called near-human, and that each rep saved 10+ hours per week on manual tasks.